A quality manager at a castings plant has been handed the job of setting up a new assistant for her site. She knows audits and scrap reports well, but she has never managed a server and expects questions she can't answer.

The configuration interview in the `onboarding` skill of the Claude for Manufacturing plugin is written for someone like her. Its stated audience is a quality manager, a supervisor, an estimator or a plant manager, and explicitly not an IT admin. The skill tells Claude to ask in that person's language and to put one question at a time. It also tells Claude to accept "I'd have to ask" as a complete answer. When a question reaches past what she knows, those words are enough. She starts the interview by installing the plugin and saying "set us up".